**We have a sandbox workspace that would flood our dashboards with noise. Can Claude's OpenTelemetry export cover everything but that one?**

Yes. Use the **Workspaces** field on the destination, which is the Claude Console record of your observability platform's OTLP endpoint and authentication. That field determines which workspaces' spans the destination receives from the Claude API, and it has three options: **All**, **Selected**, and **All except**.

For your setup, choose **All except** and make the sandbox workspace the exception. **Selected** suits the opposite case, where you want spans from particular workspaces only, and **All** applies when you want no workspace filtered out. Changing a destination takes the admin role in the Console organization.